`"workflows": {"type": "enabled"}` in a Claude Managed Agents (beta) agent's `multiagent` block switches on dynamic workflows, which let the agent write a program that runs many agents in phases. The agent starts such a workflow run when its `system` prompt says the task calls for one. Typical cases are work with many pieces, parallel work, and a long task that should finish sooner. Once a run is under way, the developer follows it phase by phase and can read each of its threads.